"Make it durable" is the closing step of `/claude-api build-eval`, the claude-api skill workflow that produces inputs, a runner and a grader for a Claude-powered application. The step exists because an eval is useful only if the user can rerun it. Typical reruns happen on the next model, on next quarter's traffic, or after the next prompt rewrite. In practice the step counts the eval's files and bytes, asks the user whether to commit it, and carries out the answer.